Grace curates shared tools for a consulting firm on Claude Enterprise. She wants members to move to a newer version of a Plugin that sits in the organization's library marketplace, but the switch comes back as HTTP 409, and she cannot find anything conflicting in what the API lists.

The Update Plugin endpoint of the Plugins API, `POST /v1/organizations/plugins/{plugin_id}`, has a name check for this case. When the Plugin is in the organization's library marketplace, a version other than the one currently served is refused if it would add a skill that has the name of an organization skill which the Plugins API does not list. The response is a 409 with the `error_code` `skill_name_taken`.

Grace can read the clashing name in `details.skill_name`, which tells her which skill in the new version caused the refusal.